**Is there a Claude Academy course on what AI can and can't do?**

*I've started using AI tools at work and I keep running into the edges of what they manage. Does Anthropic's learning site have anything on that, and what would it be called so I can find it?*

Yes. Claude Academy, the site at academy.claude.com, has a course titled "AI Capabilities and Limitations", which you can find among the site's Courses. The material is arranged as a run of lessons grouped into sections: an opening section, four topic sections named Next Token Prediction, Knowledge, Working Memory and Steerability, and a closing section. A Course Quiz and a completion badge come at the end.